**The cost of staying with your first-choice model**

After server-side fallback answers on a Claude API message thread (beta), you may prefer to stick with the model you originally named. That choice has a price: nothing is stored until that model answers, and each further fallback reply forces another full-conversation create request on the following turn. Under sticky routing, where later create requests might go directly to the fallback model, this might happen turn after turn. The approach, also used by the SDK thread helper, is to resend with `model`, `fallbacks` and the remaining parameters untouched.